**`CallError::Timeout` in the Claude API Rust SDK**

`CallError::Timeout(error)` is what a request returns when it times out. It is a variant in its own right, so an arm written for `CallError::Api` does not match it.

```rust
use anthropic::CallError;

match client.messages().create(params).await {
    Ok(message) => println!("{}", message.text()),
    Err(CallError::Timeout(error)) => eprintln!("Timed out: {error}"),
    Err(error) => return Err(error.into()),
}
```

In this example, `client` and `params` are the usual client and message parameters. The closing arm converts every remaining error with `into()` and hands it to the calling function.